A developer who has just written a webhook handler for customer-managed encryption key problems on the Claude API may look for a way to trigger a sample delivery. Anthropic provides none for these events. A real refusal by the organization's key management service (KMS) is the only trigger for the pair, which organization webhooks (beta) name `external_key.failed` and `external_key.recovered`.